**Sound from the reference, words from the prompt**

Two different inputs shape the dialogue in a multi-segment Seedance 2.0 R2V video, as the QuickDesign skill's voice-continuity reference explains it. The words are set by quoted speech in each segment's own prompt, so every segment can say something new. Timbre, pacing and accent feel, which together make up the voice character, are held steady from segment to segment by the reference audio passed in `audio_urls`, which has no say over the wording.